Keyword research, along with blog posts and landing pages that are either drafted or published, makes up the search engine optimization (SEO) work that one Claude marketplace plugin offers. A user asks in a Claude chat, and an autonomous AI marketing agent carries out the task. The listing that describes this SEO work belongs to Helena by Enrich Labs.